Claude Haiku 5.5 and Claude Sonnet 5.6 both cost less than Claude Opus 4.8, which is $5 input / $25 output per million tokens. Claude Sonnet 5.6 is $2 / $10, and Claude Haiku 5.5 starts from $0.10 / $0.50. All three have a 1M-token context window and 128K max output. The two cheaper models default to `medium` effort on the Claude API. Their thinking labels differ: "Adaptive (always on)" for Claude Sonnet 5.6 and "Adaptive" for Claude Haiku 5.5.